**Isn't talking to Claude by voice a paid, phone-only thing? I'm on the Free plan and mostly use a laptop.**

Neither restriction applies. Claude's voice mode, the feature for spoken conversations with Claude, is offered on every plan: Free, Pro, Max, Ultra, Team, and Enterprise. It runs in Claude Mobile on iOS and Android, in Claude Desktop, and on the web, so your laptop will work through either the browser or the desktop app. The phone does have an edge, because voice mode is built to work best there, so try the mobile app if you have the choice. Apple Watch owners can also talk with Claude from the watch.